**A log that says only "400"**

The health check that Gareth administers for an insurance broker looks up a Claude model every morning. When it fails, the log records only the HTTP status 400, which does not tell him which error came back.

The check calls the Get a Model endpoint of the Claude Models API, `GET /v1/models/{model_id}`. Like any method, it can return the general HTTP errors. It can also return two error codes:

| Code | HTTP status |
|---|---|
| `claude_code_key_creator_not_member` | 400 |
| `organization_on_hold` | 400 |

Because both share status 400, the status alone cannot tell them apart. Each code appears in the response body as the value of `error.details.error_code`. Gareth changes the health check to parse the body of a failed response, log that field next to the status, and keep a fallback branch for the general HTTP errors.